The class `ToolBash20250124` exists under the same name in the Java, C# and PHP SDKs for the Claude API, where it declares the Anthropic-defined bash tool.

Java, from `com.anthropic.models.messages`:

```java
.addTool(ToolBash20250124.builder().build())
```

C#, from `Anthropic.Models.Messages`:

```csharp
Tools = [new ToolBash20250124()]
```

PHP:

```php
tools: [new \Anthropic\Messages\ToolBash20250124()]
```

None of the three passes an input schema, as the tool's schema is built into the model. The commands Claude requests are executed by the developer's own code.